**Q: Claude on my Android phone just popped up asking for my location. If I say no, does the rest of the app stop working?**

You can decline and keep using Claude's other capabilities. Claude for Android requests a permission only when a specific feature needs it, such as location or calendar access, and it asks in context with a clear explanation of why the access is needed. The prompt offers three options:

- **Allow once**
- **Always allow**
- **Don't allow**

Choosing Don't allow for location, for example, still leaves you able to draft messages and emails, which require no permissions. You can change your choice at any time in your device's Settings > Apps > Claude > Permissions.